**My plan for moving Claude Opus 5.5 in Microsoft Foundry from Hosted on Anthropic to Hosted on Azure: delete the current deployment, then recreate it. Any objections?**

Reverse the order, because deletion comes last. Claude Opus 5.5 is offered under both hosting options, which determine whether inference runs on Anthropic or Azure infrastructure. The migration has three steps:

1. Create a new deployment of the model's Hosted on Azure version, in the same Foundry resource or a new one.
2. Update the application to send the new deployment name in `model`.
3. Delete the old deployment once traffic has moved.

The same sequence works in the other direction. Before switching, note that deployments hosted on Azure reject some features, such as code execution and the Files API, with `400 Bad Request`.